# Outflow, inflow and gas arrows compared in tres-tx-story

Three kinds of arrow appear in the transaction diagrams produced by `tres-tx-story`, a skill in the TRES Finance plugin for Claude Code. Outflows go from the left wallet to the smart contract, inflows go from the contract to the right wallet, and the gas arrow represents the network fee. They differ in color, dash pattern and speed.

| Arrow | Line and label color | `stroke-dasharray` | `flowDash` timing |
|---|---|---|---|
| Outflow | red `#dc2626` | 8 5 | 1.1s linear infinite |
| Inflow | green `#16a34a` | 8 5 | 1.1s linear infinite |
| Gas | orange `#ea580c` | 4 4 | 1.7s linear infinite |

All three share one keyframe, while cards and sections use a second, applied as `fadeUp .5s ease forwards` with staggered delays:

```css
@keyframes flowDash { to { stroke-dashoffset: -40; } }
@keyframes fadeUp   { from { opacity:0; transform:translateY(14px); } to { opacity:1; transform:translateY(0); } }
```

Direction also sets the gas arrow apart. It always points straight down from the bottom of the left wallet circle, leaving a 2px gap (y1 = `node_centre_y` + 46 + 2, where `node_centre_y` is the circle's vertical centre and 46 its radius), and it runs for 55px. The label is anchored with `text-anchor="start"` at x=98, to the right of the line, and a small pill reading "network fee" is centred at x=90 under the arrow tip.

The nodes have their own fill and stroke pairs: `#EAF3DE` with `#639922` for the internal wallet that sends, `#dcfce7` with `#16a34a` for the internal wallet that receives, and `#EEEDFE` with `#7F77DD` for the smart contract. The stat cards under the diagram repeat the arrows' scheme, with red for total sent, green for total received and orange for gas paid.